A drafted blog post about a drone-photo stitching tool contains the line, "Because the commands run on our own rack, the store-nothing terms kick in automatically." The author asks a colleague to check it before publishing.

The sentence is missing a condition. The tool uses Claude Managed Agents (beta) with self-hosted workers, programs on the team's rack that claim sessions and run tool calls. Managed Agents is not eligible for zero data retention (ZDR). The sole exception reads "self-hosted Managed Agents under Legacy ZDR", and it has two parts that must both hold: the deployment is self-hosted, and it falls under Legacy ZDR. Self-hosting without Legacy ZDR is not listed as eligible.

The rack satisfies the first part only. If the team is not under Legacy ZDR, the corrected line should say that the agent is not ZDR eligible and that session transcripts persist until deleted.